To read a list of memory stores into a Terraform configuration, use the Anthropic Terraform provider (public beta, source address `anthropics/anthropic`). The stores come back in a read-only Attributes List named `items`, and every argument that shapes the request is optional. The data source that performs this lookup is `anthropic_beta_bedrock_memory_stores`.

```hcl
data "anthropic_beta_bedrock_memory_stores" "stores" {}

output "memory_stores" {
  value = data.anthropic_beta_bedrock_memory_stores.stores.items
}
```